**`request_id` in `claude_code.tool_decision`**

`request_id` on Claude Code's OpenTelemetry event `claude_code.tool_decision` identifies the API response that contained the tool call, or that contained the Code Mode code that made the call. Use it to join a permission decision to that response's API events. The attribute requires Claude Code v2.1.310 or later. It is absent when the response had no request ID, or when no API response contained the call or its code.